Video must be on for a virtual camera to be used in a Zoom meeting, so the video bot example in the Zoom plugin (Windows Meeting SDK, anthropics/knowledge-work-plugins) joins with video enabled and audio off. It uses the user type `SDK_UT_WITHOUT_LOGIN` and supplies a meeting number, password and display name in the fields `meetingNumber`, `psw` and `userName`. Those fields and both flags are set via `joinParam.param.withoutloginuserJoin`, whose type is `JoinParam4WithoutLogin`.

```cpp
JoinParam4WithoutLogin& params = joinParam.param.withoutloginuserJoin;
params.isVideoOff = false;
params.isAudioOff = true;
```